Knowledge work, together with coding and long-running agents, appears in the description of two Opus models in the Claude Messages API: `claude-opus-5-5` and `claude-opus-5-6`. A shorter description, powerful intelligence for long-running agents and coding, covers `claude-opus-4-6`, `claude-opus-4-7`, `claude-opus-4-8` and `claude-opus-5`. A request selects whichever one should complete the prompt by placing its identifier in the `model` body parameter.

```json
{
  "max_tokens": 512,
  "messages": [{"role": "user", "content": "Hello there."}],
  "model": "claude-opus-4-8"
}
```